During a night shift at a payments-monitoring vendor, an engineer detaches the package of access meant for incident duty from a channel, and it works. Minutes later she tries to turn it back into an ordinary package and is refused. The developer who locked the setup gets asked why.

Claude Tag read-only mode, in the beta Claude Tag API for Claude Enterprise organizations only, separates the two actions. A Bundle holds instructions, repositories, plugins, credentials, and domains for Claude. With the mode on, converting a Bundle into the on-call Bundle, or converting it back into a normal one, is refused, even for an organization owner.

Attaching, detaching, and deleting are treated differently for two Bundles. People can still do all three to the on-call Bundle and to a channel's own Bundle, wherever those are attached.